**If I push a hook through the admin console, does Claude Code deliver the shell script to every laptop too?**

It doesn't. Claude Code managed settings are deployed by a platform team through mobile device management (MDM) or the admin console. Settings delivered from the admin console can carry the `hooks` entry, meaning the JSON that names the event, matcher and command, but they can't carry the script file that the command refers to. Use MDM to install the script on each machine, at the absolute path given in the entry, such as `/opt/example-corp/claude-hooks/release-gate.sh`, in a folder only an administrator can write to. If the entry sets `"onFailure": "block"`, which needs Claude Code 2.1.295 or later, Claude Code blocks the call whenever the script can't start.